# How to test an MCP server with DPoP-bound tokens in the MCP Inspector

DPoP (RFC 9449) produces sender-constrained tokens, which are presented together with a signed proof. MCP defines its use in an experimental DPoP extension. The MCP Inspector leaves it off by default, and you enable it one server at a time.

**1. Turn it on for the server.** Use whichever route matches your client:

- Web: check **Use DPoP (sender-constrained tokens)** under Server Settings → OAuth Settings.
- CLI: pass `--dpop`.
- mcpdo: run `mcpdo connect --dpop`.
- TUI: press **X** on the Auth tab.
- Catalog file: add the setting to the server's entry.

```json
"oauth": { "dpop": true }
```

That `oauth` block is also where the server's client id/secret, scopes, enterprise-managed flag and step-up policy are recorded.

**2. Connect and authorize.** The Inspector creates a single ES256 key for this server and attaches a signed DPoP proof to each token request.

**3. Note the token type that comes back.** If the authorization server replies with `token_type: DPoP`, every request to the MCP server presents the token under the `DPoP` scheme with a newly signed proof. A `use_dpop_nonce` challenge is answered once. If the authorization server disregards the proof and issues Bearer tokens, it is unaffected by the setting.

**4. Read the Network log with redaction in mind.** The `DPoP` request header is redacted there, just as `Authorization` is.

**5. Expect the key to follow the tokens.** It is saved with them and cleared with them. The private half is kept in the secret store and never in `oauth.json`. When `MCP_INSPECTOR_PERSIST_TOKENS=none` is set, the key is not saved at all.